# Worked Example: Sorting Rivals for a Project Management Tool

Suppose a team sells a dedicated project management tool and applies the framework in the competitive-brief skill, part of the product-management plugin in Anthropic's anthropics/knowledge-work-plugins repository. The framework has four levels: direct competitors, indirect competitors, adjacent competitors (products that do not compete today but could) and substitute solutions. The team has five hypothetical cases to sort.

**Another project management product keeps appearing in the team's deals and in review site matchups.** It solves the same problem for the same users in the same way, so it is a direct competitor. Customer comparisons are a further place where direct competitors show up.

**Some prospects track projects in spreadsheets.** The skill uses spreadsheets versus a dedicated project management tool as its example of an indirect competitor: a different approach to the same user need.

**Other prospects do nothing or use a manual process.** This is "non-consumption", which the skill also counts as indirect competition.

**One buyer hires a person instead of buying software.** That is a substitute solution, an entirely different way of meeting the underlying need.

**Another buyer outsources the process entirely.** This too is a substitute. The skill's remaining substitute example is using a general-purpose tool such as Excel or email instead of a specialized one, so spreadsheet-style tools appear in its examples at two levels.

When the brief turns to Strengths and Weaknesses, the skill tells Claude to record where each competitor genuinely excels and what customers praise, along with where it falls short and what customers complain about. The account must be honest and evidence-based, and must neither dismiss a competitor nor inflate its weaknesses.